**Do developers get a heads-up before they hit their spend cap?**

*We're about to turn on spend limits in our Claude apps gateway, and I'd hate for people to be cut off with no notice. Does Claude Code tell them they're getting close?*

It does, twice. Claude Code warns a developer once utilization passes 75% and again once it passes 95%. A developer can have daily, weekly, and monthly caps at the same time, and the warnings track whichever cap is the most consumed.

Check versions on both sides before relying on this: the warnings need Claude Code v2.1.225 or later on the developer's machine and v2.1.225 or later on the gateway server. They come from the `anthropic-ratelimit-unified-*` headers that the gateway adds to successful `/v1/messages` responses for a developer who has a cap.